Where the words of a contract matter, as with defined terms or operative clause language, Anthropic's corporate-legal tabular review needs a character-for-character quote, and the `verbatim` column type supplies it. Sorting clauses into user-defined options (present/absent, yes/no, or "sole consent" / "consent not unreasonably withheld" / "silent") is the job of `classify`. A short summary in free text comes from `free`, which is the one prone to drift and is reserved for cases no other type covers. These types are set out in the `tabular-review` skill.